**Q: Has Anthropic released anything that hooks Claude up to the tools law firms and legal departments use?**

Yes. Anthropic announced in the Claude changelog that Claude now connects to legal software through more than 20 new MCP connectors and 12 practice-area plugins. The entry is titled "Claude now connects to legal software with 20+ connectors and 12 plugins".

The release has two parts. The connectors are the links between Claude and the software that legal teams already rely on. The plugins sit on top of those connectors and package the tasks lawyers run most, with one plugin for each legal role. Both the connectors and the plugins are open source and available in Claude Cowork.